**Limiting the hosts a Managed Agents agent fetches from**

Confining an agent's web fetching to certain domains and their subdomains calls for `allowed_domains`. Keeping it away from certain domains, subdomains included, calls for `blocked_domains`. Pick one, because a `web_fetch` override cannot use both fields together. The override sits in the `configs` array of the built-in toolset, `agent_toolset_20260401`, in a Create Agent request to the Claude API (`POST /v1/agents`), which is in beta and must send `managed-agents-2026-04-01` in `anthropic-beta`.

```json
{
  "type": "agent_toolset_20260401",
  "configs": [
    {"name": "web_fetch", "blocked_domains": ["ads.example.com"]}
  ]
}
```